No error came back when a real-estate listing service added the new request fields to its older Claude model, so the developer assumed long neighborhood guides would now continue after the length limit. They still ended mid-sentence.

An accepted request doesn't prove full support. Resumable Messages are in beta on select models, with the `resumption-2026-10-08` header. On the Claude API, support covers Claude Opus 4.8 and Claude 5 and later models. Models earlier than those accept the request, yet they can pause only directly after a server tool call or result. A plain text guide that uses no server tools gives them no such point.

The fix is to switch to a supported model, such as `claude-opus-4-8` or `claude-sonnet-5-6`, and keep `"resumption": {"type": "enabled"}`. If the service later moves to a cloud platform, check again, because a cloud platform might support fewer models.